**Q: We run Node, Flask and Go services. What kinds of security review can Claude Code do across a mixed stack like that?**

Anthropic's guide "Scaling agentic coding across your organization" says organizations can use agentic coding tools themselves as security reviewers. With multi-layered security analysis, you configure Claude Code to perform different types of review: static analysis for common vulnerabilities, architectural review for security patterns, and compliance checking against your internal policies. With context-aware vulnerability detection, you get Claude Code to understand your specific technology stack and security requirements. That second practice fits your situation, since the guide notes that a Node.js application has different security considerations than a Python Flask app or a Go microservice.